**"libvideosdk.so: cannot open shared object file"**

"libvideosdk.so: cannot open shared object file" is a runtime error in Zoom Video SDK for Linux applications. The Zoom plugin, a partner-built Claude plugin in Anthropic's knowledge-work-plugins repository, offers two alternative fixes. The first appends the SDK library folder to the loader path:

```bash
export LD_LIBRARY_PATH=$LD_LIBRARY_PATH:/path/to/lib/zoom_video_sdk
```

The second sets RPATH on the CMake target, covering both `BUILD_RPATH` and `INSTALL_RPATH`:

```cmake
set_target_properties(${PROJECT_NAME} PROPERTIES
    BUILD_RPATH "${CMAKE_SOURCE_DIR}/lib/zoom_video_sdk"
    INSTALL_RPATH "${CMAKE_SOURCE_DIR}/lib/zoom_video_sdk"
)
```